Do you need to scan a Claude Messages API response for server tool calls that lack results? Not if your loop is consistent. When the API gets back Claude's content as is, your tool results with nothing else in that user message, and an identical tool list, it attaches the results to the open turn, executes the pending server tool, and proceeds. Also resend any `container` ID and, for a pending `mcp_tool_use` block, `mcp_servers`. Later requests list the first response, then your results, then the next response, without merging them. Apply these steps to every `tool_use` response.